The Zoom plugin for Claude includes a Python and build toolchain caveat in its Electron Meeting SDK troubleshooting notes. According to those notes, the sample package notes mention distutils-related build issues with newer Python and suggest older Python versions. The plugin's own recommended action is to "pin build environment versions in CI and document exact toolchain used for your release branch", where CI means continuous integration.